The Managed Agents API is the API that supports permission policies, the Claude Managed Agents settings that determine which tool calls can run. Support there is always on, and its status is beta. What a developer chooses is the policy itself, set in the agent's `tools` configuration: `auto` lets the server allow, deny or ask about a call, `always_ask` makes each call wait for approval, and `always_allow` runs calls without a check. Requests need the `managed-agents-2026-04-01` beta header.